An esports broadcast overlay should display Claude's match commentary as it is generated. The Java developer has a stream open but can't find the words in it, because the items coming through are event objects and not strings.

Events of a Messages API stream in the Anthropic Java SDK have the type `RawMessageStreamEvent` and are read from `streamResponse.stream()`. Two `flatMap` steps narrow them down to text deltas, the small pieces of new text:

```java
try (StreamResponse<RawMessageStreamEvent> streamResponse = client.messages().createStreaming(params)) {
    streamResponse.stream()
        .flatMap(event -> event.contentBlockDelta().stream())
        .flatMap(deltaEvent -> deltaEvent.delta().text().stream())
        .forEach(textDelta -> System.out.print(textDelta.text()));
}
```

The first step keeps content block delta events, and the second keeps the deltas that carry text. Each survivor's `text()` is a printable fragment, which the overlay can draw in place of the `System.out.print` call. If the full commentary is needed later, `MessageAccumulator` builds it from the events, so the fragments should not be joined by hand.